Members of a birdwatching club upload huge photos, phone recordings of birdsong, and trip reports in assorted office formats. The club app's developer normalizes everything with four separate scripts on his laptop and would like an agent to take over.

Claude Managed Agents (beta) fits, because its cloud sandbox, an isolated Linux container on Anthropic-managed infrastructure, includes a converter for each kind of upload:

- ImageMagick (`convert`, `identify`) manipulates images, such as the photos.
- `ffmpeg` processes audio and video, such as the recordings.
- LibreOffice, running headless (without a graphical window), converts Office documents.
- `pandoc` converts documents between formats.

He runs the agent in a `cloud` environment and tells it which tool to apply to which file type; no installation step comes first. Batches need to fit the sandbox's disk of up to 10 GB. On a self-hosted sandbox, his own worker would have to provide these tools.